**Q: I turned off the classifier review for plan mode in my Claude Agent SDK app, yet Claude ran `ls` and my callback wasn't called. Did the setting fail?**

That behavior doesn't indicate a failure. In the `plan` permission mode, a read-only shell command such as `ls` runs without reaching your `canUseTool` approval callback. The same holds for a `WebFetch` call to a preapproved documentation domain. Both run this way whether auto mode's classifier review is on, off, or unavailable because auto mode isn't available.

Setting `useAutoModeDuringPlan` to `false` affects other calls. For instance, a `WebFetch` call to any other domain reaches your callback with the review off, provided no allow rule approves it.